`RuntimeError("Claude declined to classify this ticket.")` is the error that the deployed ticket classifier raises in Anthropic's Python example for the Claude API. It fires when the response's `stop_reason` equals `"refusal"`, meaning Claude declined the request:

```python
if message.stop_reason == "refusal":
    raise RuntimeError("Claude declined to classify this ticket.")
```

The check sits directly after the API call and ahead of any parsing. A declined response has no complete text, so the function stops rather than trying to extract a summary and an intent from it.